**True or false: five statements about Claude's browser use tool**

The browser use tool, declared as `browser_toolset_20260801` in a Messages API request, lets Claude read and interact with webpages. Decide whether each statement holds before reading the answer.

**1. Anthropic's servers perform the clicks and navigation.**
False. This is a client-side tool, and your application carries out every call in a browser it runs. Anthropic neither runs the browser actions nor retains page content beyond standard API handling.

**2. If browser use were outside HIPAA readiness, the API would reject the request.**
False. The tool is not HIPAA eligible and is not covered under HIPAA readiness, and requests that include it still go through unblocked. Acceptance of a request says nothing about HIPAA coverage.

**3. The tool is eligible for zero data retention (ZDR), with a condition attached.**
True. It is ZDR eligible, and restrictions apply to Covered Models. Both this status and the HIPAA status concern `/v1/messages` requests that use the `browser` toolset.

**4. Every Claude Mythos version supports browser use on Amazon Bedrock (bedrock-runtime).**
False. The bedrock-runtime list names Claude Mythos 5.2 and Claude Mythos 5.1 and omits Claude Mythos 5.

**5. Claude Opus 5.6 supports browser use on Microsoft Foundry (hosted on Azure).**
False. The Opus models listed for that platform are Claude Opus 5.5, Claude Opus 5, and Claude Opus 4.8. Claude Opus 5.6 is missing, as are all Claude Fable and Claude Mythos models.